**Q: I built a skill our whole company should be using. Does each coworker have to upload their own copy to Claude?**

Not if your organization is on a Claude Team or Enterprise plan. On those two plans, a skill can be provisioned for the organization, which makes it available to all users in that organization. A skill here means a package of instructions, and optionally reference files or scripts, that gives Claude specialized knowledge or a workflow, such as a company's brand guidelines.

Skills require code execution to be enabled. Before rolling one out, test it yourself: enable it in your skills list, try several prompts that should trigger it, and review Claude's thinking to confirm that the skill loads.